Reviewing the day, processing orders and tracking numbers, keeping prices, stock and the catalog in order, and preparing sales and purchase lists make up the routine of running one's own Horoshop (Хорошоп) online store. Within the Claude marketplace plugin Store Manager for Horoshop by MakeBox, the listing assigns this chat-based work to makebox-horoshop-manager.